**Dispatch chats after the retirement**

Dispatch chats move only if the user chooses to move them. They come from Dispatch, a limited beta feature of Claude Cowork through which a person messaged Claude from their phone and had it work on their computer. Now that Dispatch is retired, a user who wants to keep those chats can follow the Claude support article titled "What happened to Dispatch in Claude Cowork", which covers Dispatch memory as well.